A help desk lead at a university received a ticket: a researcher found the browser inside the Claude desktop app more limited than before, even in ordinary chat. The only recent change was a managed policy that the team had meant for coding sessions.

That policy set `disableBrowserExternalNavigation`. Setting this key or `browserExternalPageTools` also restricts the desktop app's built-in browser, both in chat and in Cowork sessions of every kind: local, full VM sandbox, and remote. The reach is wide because the desktop app reads these two keys itself, separately from Claude Code. It takes them from the admin console or from the device's MDM policy or managed settings file. Before deploying either key, an administrator should expect it to affect people who only chat or use Cowork.